**An error fix says to turn my async tool calls into ordinary calls. Some are still running. Where do I begin?**

Start by ending each running call. In the Claude Messages API, an ordinary call has exactly one final result, so either wait for the running call's final result or end the call yourself.

Next, edit `messages`. Replace each async call's first result with one final result that holds the output Claude should keep. Leave out any text saying that the call is running. For example, if the first result reported that a report was being generated, the replacement should contain the finished report output and omit that progress note.

After these two steps, the late results still need to be removed. If the fix names a single call, apply the steps to that call alone.